In Gambit Robotics' kitchen device, Claude uses optical character recognition (OCR) to read recipe text from photos, including handwritten recipes. Co-founder Nicole Maffeo ranked that ability below others, saying "OCR matters, but reasoning and extended context matter more." In Anthropic's case study she identified Claude's real differentiator as its ability to reason through complex, real-world situations while maintaining long-running context and natural conversation.